A curriculum designer building an adult digital-skills course is challenged in a planning meeting: maybe the patterns in Anthropic's AI Fluency Index (February 2026) are just quirks of when the data was collected or which language people used. The report addresses this with two checks on its Claude.ai sample. Most behavior rates varied by only 1–5 percentage points from day to day during January 20–26, 2026, and by 3 percentage points or fewer across English, French, Spanish, Chinese, Japanese, and German. Anthropic takes these findings together to suggest that the patterns reflect consistent habits in how people engage with AI, and are not artifacts of timing, day of week, or linguistic and cultural context. The designer should say "suggest," not "prove," and mention that the data spans a single week.